Creating or copying a GrowSurf campaign through Claude maps to the tools `growsurf_create_campaign` and `growsurf_clone_campaign`. Rewards have a create and delete pair, `growsurf_create_campaign_reward` and `growsurf_delete_campaign_reward`. Webhooks have a matching pair, `growsurf_create_campaign_webhook` and `growsurf_delete_campaign_webhook`. All six belong to GrowSurf, the Claude marketplace plugin for building and managing referral and affiliate programs.